**Q: I always put "AI contributed to this work" at the bottom of my documents. That covers it, doesn't it?**

No, that line is too vague to tell your reader anything useful. An AI diligence statement, the disclosure of how AI figured in your work along with your commitment to the result, should name the specific tasks AI assisted with. Examples are drafting, research synthesis, data analysis, editing, and formatting. If Claude synthesized your background research and formatted the document, say exactly that. A sentence like "I used Claude for research synthesis and formatting" tells the reader which parts of the work involved AI, and your current line does not.